**Why does October 8, 2026, matter for chat deletion?**

*A coworker says the date affects files that Claude gave users. We're on Claude Enterprise and use the Compliance API.*

It marks one of two exceptions. In the unified Claude experience, where a chat can continue in a session in the cloud, almost all files that Claude gives a user are deleted with the chat. They stay when another chat or project in your organization uses them. Separately, files that Claude gave before October 8, 2026, can remain no matter how the chat is deleted, so the deletion method makes no difference for them.

Plan for this before deleting: once a chat is gone, no Compliance API endpoint lists its remaining files by chat. Collect the file IDs from Get chat messages while the chat exists.